**Signing in to a managed MCP server with the OS identity broker**

Organizations on a commercial or Microsoft 365 GCC tenant of Microsoft Entra ID can have Claude Desktop sign users in to a managed MCP server through the operating system's identity broker. GCC High and DoD tenants can't use this setting. Browser sign-in remains the fallback on any device where the broker is missing, which is the reason not to remove the registered redirect URI. In an MDM or bootstrap configuration, the administrator supplies `tenantId`, `clientId` and `scope` among the entry's `oauth` keys and gives `oauth.authFlow` the value `broker`.